`null` in a Usage and Cost Analytics API report grouped by both project and project tag marks usage that has no project or no tag value. A claude.ai project with no value for the tag has `null` in the tag field only. Usage outside every project has `null` in the project field and the tag field. Rows exist only for combinations of project and value that have usage or cost. A project tag is a label set on a project, and this beta reporting is limited to Claude Enterprise organizations.